Users with different access levels can share one agent loop, Anthropic says, with no need for a separate agent at each permission level. Every tool verifies what the calling user is allowed to see or do and, if the answer is no, sends back a plain refusal readable by the model. Step dependencies follow the same pattern: when Y depends on the output of X, the tool for Y looks for that output and responds with an actionable instruction. Anthropic's October 2026 guidance on folding subagents frames this as keeping hard preconditions few and placing the necessary ones inside tools.